Working on a locked-down laptop with no research tools connected, a lawyer wants to check a salary threshold for a new hire. She assumes her employment plugin has the number built in.

It does not, and the omission is intentional. Skills in the Employment Counsel Plugin (`employment-legal`), in Anthropic's anthropics/claude-for-legal repository, do not store substantive legal rules. The README's examples include salary thresholds, restrictive-covenant enforceability, final-pay timing, release consideration periods and country-specific employment frameworks.

Every jurisdiction-specific rule is instead researched and cited at the time of review. For that reason the README lists legal research access as a prerequisite. Before running a review, the lawyer should make sure the session can reach the research tools she relies on, such as web search, internal legal research integrations or team reference materials.